**Human spot-checking in a Claude app eval**

Human spot-checking is the eval grading method reserved for Claude app outputs where even a rubric (a written list of criteria for a model judge) is hard to produce. A person takes a small, curated subset of cases and grades each one by hand. A typical question for it is "does this legal brief demonstrate sound reasoning?" For such outputs, a handful of hand-graded examples may be worth more than a hundred graded by a model. The trade-off should be stated plainly: relying on a human grader limits how often the eval can run.